**Separating members' personal marketplaces from the organization's own**

Members of a Claude Enterprise organization can have personal plugin marketplaces, and these show up in the same listing as the marketplaces the organization owns. To see just the personal ones, filter on `owner_type` with the value `user`; the value `organization` gives the other group. A `source` filter is also available, and a page holds between 1 and 1,000 entries as set by `limit`. The most recently created marketplace comes first, because the sort key is `created_at` in descending order. All of this is handled by the Plugins API's `GET /v1/organizations/plugin_marketplaces`, called with an Enterprise Admin API key carrying `read:plugins`.